After a morning on a roof with his hands full, Dev, an electrician, comes down to a pile of things to sort out: calls he couldn't pick up, a text from a supplier somewhere in his history, a voicemail, and a colleague he needs to reach who may or may not be available.

RingCentral Phone, a plugin on the Claude marketplace, covers each of these for a RingCentral user. Its listing says a user can catch up on missed calls, search SMS conversations, review voicemail and message details, check call recordings or AI notes, look up contacts, and see user presence. The stated benefit is doing all of this without jumping between tools, so Dev can work through his missed calls, texts and voicemail from Claude.